Twelve is the number of top-level plugin directories in Anthropic's repository of legal agents, skills and connectors. Nine are named for practice areas: `commercial-legal`, `corporate-legal`, `employment-legal`, `privacy-legal`, `product-legal`, `regulatory-legal`, `ai-governance-legal`, `ip-legal` and `litigation-legal`. The other three are `legal-clinic`, `law-student` and `legal-builder-hub`. A registry of plugins sits at `.claude-plugin/marketplace.json`. The repository is Claude for Legal, published on GitHub as anthropics/claude-for-legal.